**How long `claude mcp add --web` waits**

`claude mcp add --web` keeps checking claude.ai while you finish adding a connector (a remote MCP server on your claude.ai account), and it ends by itself once the connector is connected. Press Enter to trigger a check immediately. The wait is capped at 10 minutes; if that isn't enough, complete the work on claude.ai and run the command again. The command requires a claude.ai login and Claude Code v2.1.330 or later on Pro, Max, or Ultra, or v2.1.332 or later on Team or Enterprise.